Summarizing technical reports on suspicious file behaviors, generating internal code and searching a codebase, and turning raw security data into accessible reports are three jobs that one cybersecurity company gives Claude. Anthropic's case study labels them Threat Analysis, Code Intelligence, and Security Reporting, in that order, and presents them as the three key ways Claude enhances Stairwell's security platform.